**The `type` field of seeded `mcpServers` entries**

Each `mcpServers` entry that a Claude Code self-hosted runner captures from the host's `.claude.json` needs a `type` the runner recognizes. An entry with an unrecognized `type` is dropped, and the runner logs a startup warning for it, which explains why that MCP server is absent from sessions. To see which servers did arrive, start a session on the environment and ask Claude to list its MCP tools. Self-hosted environments are in public beta on Team and Enterprise plans.